**My audit report of preserved-thinking breaks lists our model router, shifting cache markers and tool sort order. A reviewer says to cut all three. Is she right?**

She is. Preserved thinking on the Claude API (Claude Fable 5.2, Claude Mythos 5.2, Opus 5.5+ and others) has a prefix check that compares the system prompt, the set of tools and the messages before each `thinking` block. `cache_control` markers and a reordered `tools` array don't change that compared prefix, so they are Tier 0 non-edits and stay out of the report.

Switching models mid-conversation is Tier 0 as well, because a switch is not a prefix edit. One caveat applies: a separate model check decides whether the current model can read a given thinking block at all, so Tier 0 here speaks only to the prefix check.